**I set `always_ask` on my deploy tool, so its token is protected, right?**

*The tool's code and token live on the same machine as my self-hosted Claude Managed Agents worker. Nothing runs without approval, so I figured that covers it.*

The policy covers less than that. In Claude Managed Agents (beta), a permission policy decides one thing: whether the model's call to a tool runs. Code executing on the worker's host can still reach a custom tool's code or credentials directly, with no call to that tool involved. That includes commands the agent runs through `bash`, so the policy does not stand between a shell command and your deploy token.

A custom tool that needs `always_ask` or `auto` should be served from a process that the sandbox can't reach.